`git config --system` in the Dockerfile is how you ship a git identity in a Claude Code self-hosted runner image instead of using the runner's `--configure-git` flag. System-wide config applies whichever user the runner process runs as:

```dockerfile
RUN git config --system user.name "Claude" && \
    git config --system user.email "noreply@anthropic.com"
```

Your own bot identity works too, because the runner doesn't override these values. With no identity at all, `git commit` fails with `Please tell me who you are` and sessions can't make progress. Self-hosted environments are in public beta on Team and Enterprise plans.